**What a model needs to know about a custom tool**

Three pieces of information describe a custom tool: what it is called, when it should be used, and which inputs it accepts. The inputs can be written as a plain dictionary of Python types, and the conversion to JSON Schema happens automatically. In the Claude Agent SDK for Python, all three are passed to a decorator placed above an async function:

```python
@tool("search_company_news", "Search recent news coverage about...", {"company": str, "topic": str})
async def search_company_news(args: dict) -> dict:
    return {"content": [{"type": "text", "text": "..."}]}
```

That decorator is `@tool`, and its arguments are name, description and input schema.